**We put the Taboola Pixel on our site a while back, and honestly I can't tell whether it's doing anything. Can Claude help me work out what's going on?**

The Realize Plugin in the Claude plugin marketplace has a component for this, called diagnose-tracking. It diagnoses three things about the Taboola Pixel on an advertiser's site: whether the pixel is installed correctly, whether it is actually firing, and whether it is feeding conversions into Realize. After the diagnosis, diagnose-tracking routes the fix. Your situation, where the pixel is on the site but its behavior is unknown, fits those checks, since installation, firing and conversion flow into Realize are all covered.